Putting a password on a PDF from Claude Desktop is the job of `pdf_password_protect`, and `pdf_unlock` is the tool for unlocking one. A watermark is added with `pdf_add_watermark`, while signing is handled by `sign_pdf`. These four tools run through the Avanquest PDF API and are listed on the Claude marketplace page for the plugin that provides them, the Avanquest PDF API Extension.